**Q: Meetings keep interrupting me. Can I stop the ai-governance-legal setup interview halfway and not lose my answers?**

Yes. Say "pause," "stop" or "let me come back to this." The cold-start-interview skill of the ai-governance-legal plugin (Anthropic's claude-for-legal repository) then writes a partial configuration to `~/.claude/plugins/config/claude-for-legal/ai-governance-legal/CLAUDE.md` with this comment at the top:

```
<!-- SETUP PAUSED AT: [section name] — run /ai-governance-legal:cold-start-interview to resume -->
```

Unanswered fields get `[PENDING]` markers, which are distinct from `[PLACEHOLDER]` markers. To continue, run the command again:

```
/ai-governance-legal:cold-start-interview
```

On finding a paused config, the skill has Claude tell you where you paused and offer to pick up there or start over. Questions you already answered are not to be asked again.